Course recommendations drawn from a learner's interests and completed learning, plus tracking of finished courses and badges, are part of Anthropic's offering for people learning to apply AI effectively and safely. Its audience ranges from everyday individual users to leaders of organizational transformation. Opening the "Learn more" tab in the Claude profile menu, or going directly to academy.claude.com, leads to it: Claude Academy.